**Decision guide: which skill in SEO Optimize Listing for Etsy fits the request**

The Claude marketplace plugin SEO Optimize Listing for Etsy, which optimizes Etsy listings for search, contains five skills: `check-listing-seo`, `write-title-and-tags`, `improve-description`, `category-and-attributes` and `optimize-many-listings`. Each is meant for a particular kind of request from a seller.

**The seller wants a diagnosis.** Requests to check, audit, score or review a listing belong to `check-listing-seo`, as does the question of why a listing is not found. This skill examines one listing's SEO (search engine optimization) and says what to fix first and why. It does not rewrite the listing.

**The seller wants a better title, new tags or keywords.** Here the match is `write-title-and-tags`, which writes or improves the title and the 13 tags. It draws on MakeBox keyword data when the seller is signed in, and it shows where each keyword came from.

**The seller wants the description improved, rewritten or shortened.** That is the job of `improve-description`. The new text is written so that buyers and Etsy search understand it, and all size, material, care, licence and delivery details are kept.

**The seller asks about categories, attributes or item details.** `category-and-attributes` checks whether the listing sits in the right category and fills in attributes such as colour, occasion or size.

**The seller has several listings, a shop section or the whole shop in mind.** `optimize-many-listings` improves titles, tags and descriptions in one go, with a preview and approval before anything goes to Etsy.